**Design note: making call themes a quarterly routine in Claude Cowork**

*Goal.* Every quarter, product and marketing should receive a one-page brief of the themes in customer call transcripts, in a consistent format, before planning begins. Themes are most useful when they arrive ahead of planning.

*Context lives in a project.* Because the analysis repeats, the transcript folder becomes a Claude Cowork project. The project keeps the theme taxonomy, instructions and memory attached.

*Standards live in a skill.* The Sales plugin's `/call-summary` skill, which clusters transcripts into themes, is only a starting point. After a run has been refined through feedback, this prompt captures the refinements:

```
Make what we've done in this task so far into a skill, or edit the /call-summary skill with my feedback.
```

Later runs then follow the team's standards.

*Timing lives in a scheduled task.* Cowork offers two ways in: typing `/schedule` in the prompt, or opening Scheduled in the sidebar.

```
/schedule Every Monday at 9am, if a new quarter folder exists under Calls, run /call-summary on the previous quarter's folder and write the themes brief there. Include a section on what's new versus last quarter.
```

The task fires weekly, but its condition ties the work to the appearance of a new quarter folder. At that point the customized skill reads the quarter that just closed and writes the brief into that folder.

*Consistency comes from sharing.* The customized skill holds the taxonomy, the segment splits and the brief format. Once it is shared, CS and sales teammates can run it on their own calls, and theme names reaching product match across regions.